**File ownership after a Claude Desktop on third-party (3P) copy**

Ownership of the copied files goes to the user, with read and write access, and the administrator sets this on the new device. No other user account gets access to the application-data directory, the Claude files folder, `~/.claude/`, or `~/.claude.json`. Windows has one exception: SYSTEM and the Administrators group keep their access. The user then launches Claude Desktop. If users sign in to get their configuration from a bootstrap server or the Enterprise Admin Console, the app asks for that sign-in once after the copy.